The definition template in the Common Room roi-attribution skill is a proposal that the user confirms or edits. Its matching, action and timing lines read as follows, where `cf_…` is a custom field id:

```yaml
match: Account domain (cf_…) = action's company domain, else contact email domain
sourced_actions: recordsAddedToSep to [sequence destinations]   # and/or tasksMarkedDone
influenced_actions: [contactsResearched, recordsActioned]
timing: { sourced: first sourced action before opp created, within 90 days;
          influenced: any action before close }
```

Accounts are matched by domain, and "sourced" has the stricter timing of the two labels.